Nadia, a startup founder, kicked off fourteen tasks with Claude in Slack before lunch. By evening most have results waiting, and she has properly read three.

Claude Tag runs as many threads as you start, so Claude is not the bottleneck. Her attention is: review capacity doesn't scale the same way, because every thread that needs her judgment routes through her serially, one after another. The fix is to keep the number of threads matched to the rate at which she can review them.

Three conventions keep the queue manageable. First, one channel per project, so threads and working context stay together and a glance shows the project's state. Second, batched reviews, since each separate return costs a context reload. Third, marking closed threads: she reacts ✅ to anything she considers done and tells her digest routine to skip those.